**Q: I'm fairly new to Python and working with tool use in the Claude API. Claude hands me a dictionary of arguments, but my function `get_current_datetime` takes keyword arguments, not a dictionary. Do I have to pull out each value by hand?**

You don't need to. Python's `**` unpacking syntax turns the entries of a dictionary into keyword arguments. The tool use block, where Claude requests the call, stores its arguments as a dictionary in `tool_use.input`, so you can unpack it right in the call:

```python
tool_use = next(b for b in response.content if b.type == "tool_use")
get_current_datetime(**tool_use.input)
```

In this example the function returns a time string such as `"14:41:05"`, which you then send back to Claude as the tool's result.